# How to assemble `differentiation.json` in the k12-lesson-differentiation skill

Anthropic's `k12-lesson-differentiation` skill has Claude describe a teacher plan and three tiered worksheets in one file, `differentiation.json`. These steps follow the skill's instructions.

**1. Lay out the three top-level parts.** They are `theme`, which carries a `primary` color; `shared`, which holds content registered once; and `documents[]`, an array of four entries.

**2. Write `shared` first.** Begin with the required identity fields, `subject`, `grade`, `standard_code` and `standard_text`, giving the standard verbatim. `duration` is optional. Register each tier task under its own key (`t1`, `t2`, …) and the exit ticket as `exit_ticket`, then compose blocks for vocabulary, sentence supports and misconceptions.

**3. Add two further `shared` entries.** `anchor_activity` is the task for early finishers, addressed to students in the second person, with directions only and no rationale. `reflect_prompt` is the closing reflective question.

**4. Declare the four documents.** One is for the teacher and three are for students:

```
{"id": "teacher_plan", "audience": "teacher", …}
{"id": "worksheet_group_a", "audience": "student", …}
{"id": "worksheet_group_b", "audience": "student", …}
{"id": "worksheet_group_c", "audience": "student", …}
```

**5. Author each document as free-form `sections`.** A section consists of a `heading` and its `blocks`.

**6. Set orientation only for a wide handout.** Adding `"orientation": "landscape"` to a document makes Design pages lay out that way. Leaving it out means portrait, and the Word renderer ignores the field.

For a filled-in model of the finished file, the skill provides `references/example_differentiation.json`.